**How to get started with the Enterprise Frontier Safeguards public beta**

Enterprise Frontier Safeguards (EFS) is Anthropic's offering that monitors for misuse while a business keeps its data in its own storage.

1. **Watch for the notice.** Anthropic said that eligible customers would be notified with instructions on getting started.

2. **Confirm the platform.** EFS is available on the Claude Platform, Claude Platform on AWS, Amazon Bedrock and Claude on Google Cloud. Microsoft Foundry support was described as coming soon when the public beta launched. On Amazon Bedrock and on Claude on Google Cloud (Google Managed), your cloud provider operates EFS, and data flows end to end inside that cloud's boundary.

3. **Read the documentation or engage a partner.** Anthropic's developer docs explain setup, and a security whitepaper explains how the architecture works. EFS can also be deployed through consulting partners such as Accenture, Deloitte, KPMG and PwC.

4. **Provide storage.** Use Amazon S3 or Google Cloud Storage in your own account; which one depends on where you use Claude. Expect the usual bill from your cloud provider for that storage, covering reads, writes and key operations, plus any applicable network transfer.

5. **Decide how to receive findings.** The automated safety monitoring in EFS, which looks for patterns of misuse across many requests, creates a Safety Case for you to review whenever it finds a risk. You can read Safety Cases from your cloud storage or through an API, and you can integrate them with security information and event management systems. A Safety Case does not contain inputs and outputs.